A school office administrator named Helen wants to hook Claude up to Google Drive and add a routine for the parent newsletter. A colleague told her which sidebar item to click, but Helen's screen doesn't show that label.

In the Claude apps, three kinds of additions are managed from one area. Connectors give Claude access to apps such as Google Drive, Gmail, Microsoft 365, or Slack. Skills record how a task should be done. Plugins bundle skills and connectors for a role. All three are managed from **Customize** in the sidebar, at claude.ai/customize.

Some sidebars show **Plugins** or **Explore** in place of **Customize**, which would explain what Helen sees. If hers shows one of those, she opens it and manages her connectors, skills, and plugins there. With **Customize**, the Drive connection is made under **Customize > Connectors**.